**I'm new to webhooks. I set one up for my Zoom chat app so that Zoom would send events to my server, but nothing ever arrives. Where do I even start looking?**

Start with three checks, taken from the error-codes reference in the team-chat skill of the Zoom plugin for Claude (partner-built, in the anthropics/knowledge-work-plugins repository). For a webhook that receives no events, it names these common causes.

One is that the endpoint, the address where your server receives events, is not reachable publicly. Another is that verification is failing. The last is a configuration mismatch: the event subscription is wrong, or you are dealing with the wrong app or account. So confirm public reachability, confirm that verification succeeds, and confirm that the subscription, app and account are the ones you intended.